**Q: We have one agent on `claude-opus-5-5` and another on `claude-haiku-5-5`. Is either model ruled out if I move tool execution to a self-hosted sandbox?**

Neither is. Self-hosted sandboxes, a beta feature of Claude Managed Agents, support every Claude model that Managed Agents offers, and both `claude-opus-5-5` and `claude-haiku-5-5` are on the supported list.

Model choice belongs to the agent's configuration. The environment is not where you set it: a `self_hosted` environment is the work queue from which your worker process picks up sessions and runs their tool calls. When you create a session, you name an agent and an environment, and the model comes from the agent. To switch models, configure the agent rather than the environment.